A skill or plugin saved locally may work in the Claude Code terminal or the Code tab of Claude Desktop yet do nothing in Cowork. Under the HIPAA configuration of a Claude Enterprise organization, that split is expected: Cowork needs an Owner to enable the **Skills** setting, while Claude Code allows skills and plugins kept on the member's computer by default, with managed settings able to disable them. Either way they are marked Not covered under the Business Associate Agreement (BAA), so members should keep protected health information (PHI) out of them.